**I have telemetry disabled in Claude Code. Can I publish our design system with `/design-sync`, and can Claude open a public artifact that another company shared?**

Publishing may work, but reading the other company's artifact won't if fetching is off. `DISABLE_TELEMETRY` can stop Claude Code from fetching the feature flags Anthropic uses to enable some features, and without them Claude can't read another organization's public artifact.

Publishing a design system as an artifact with `/design-sync` is normally blocked as well. It's allowed when two conditions hold: you're on v2.1.334 or later, and fetching was turned off by `DISABLE_TELEMETRY`, `DO_NOT_TRACK` or `CLAUDE_CODE_DISABLE_FEATURE_FLAGS`. `CLAUDE_CODE_DISABLE_NONESSENTIAL_TRAFFIC` isn't on that list. The other `/design-sync` requirements still have to be met.